**Worked example: one gap row in tres-recon-gaps**

Suppose the HTML dashboard built by the tres-recon-gaps skill (TRES Finance plugin for Claude Code) contains a hypothetical USDC row. Its gap, the calculated balance minus the historical balance, is −1,500 tokens at a unit price of $1.

**Display.** Token quantities from 1K use "X.XXXK", so the token gap reads −1.500K, with a true minus sign "−" and not a hyphen. Fiat values from $1K use "$X.XXK", giving $1.50K with the same sign. A positive gap would carry "+". The on-chain and calculated balances appear without any sign. Larger fiat amounts, from $1M, use "$X.XXXM", and those under $1K use "$X.XX". Larger token quantities use "X.XXXM" or "X.XXXB", and those under 1K show up to 6 significant figures without trailing zeros.

**Choosing an action.** The user copies either the Plug prompt or the Auto-fill prompt and pastes it into the Claude chat. The skill treats the dashboard choice as the decision, so Claude is instructed to execute the mutation at once without asking again.

**With Plug.** For `createPlug`, `Math.abs(gap)` gives an `amount` of 1500. The expression `gap > 0 ? "INFLOW" : "OUTFLOW"` yields `"OUTFLOW"`, because the gap is negative. The `timestamp` is `new Date().toISOString()`, and the `hash` is assembled as `plug_<assetId>_<walletId>_<timestamp_ms>`.

**With Auto-fill.** For `createReconciliationGapFillRule`, the rule name starts from the template `Auto gap-fill · <asset> · <wallet>` and remains editable by the user. The `assetId` is the row's `asset.key`, both dates are ISO strings, and the default `endDate` falls 2 years from today.